**Q: I'm new to this. If I add Anry to Claude, where does it get its data about visitors? Does it see what people type into my forms?**

The Anry plugin, made by Flowganise Pty Ltd for the Claude marketplace, reads sessions recorded on your own site. The recording is done by a tag that you install yourself, and you are the one who discloses it to your visitors. On forms, the listing says that form inputs are masked inside the browser. It also says that a browser sending Global Privacy Control is not recorded. Those last two points are claims made in Anry's listing. Installing the tag and telling visitors about it both fall to you as the site owner.